### Why poll when nothing is failing?

*Our EFS traffic is healthy and status webhooks are subscribed. My manager calls the scheduled profile check redundant. Is there an argument for keeping it?*

There are two. First, Anthropic can withdraw a customer's approval for Enterprise Frontier Safeguards (EFS) and then refuse that customer's requests in a workspace with EFS on. A regular check surfaces such a change sooner than failed requests do, so healthy traffic today is no reason to stop looking.

Second, status change events (`user_profile.program_status_updated`) don't cover every change. They let you check earlier than the schedule would, but they can't replace it. Keep retrieving each customer's user profile on a schedule and reading `programs.efs` (`Programs.Efs` in C# and Go).